Teams that work on AWS, Google Cloud, or Microsoft Foundry can reach Anthropic's 5.6 models on those platforms. Anthropic's changelog entry named all three when it said where the new releases could be found. The two models offered there are Claude Opus 5.6 and Claude Sonnet 5.6, which Anthropic said improve on the 5.5 versions in coding and professional work.